Plan for an instant swap when changing the secret that signs Inference hooks requests to a Claude Enterprise organization's AI security server. There is no grace window with dual signatures. The replacement value is displayed a single time, and the former value becomes unretrievable. Even so, the server should be ready for a few late requests bearing the earlier signature, which can arrive briefly after the change. The control is under **Request signing**, labeled **Rotate secret**, or **Generate secret** for an organization creating its first one.